**If I override the system prompt on one Claude Managed Agents session, have I changed the agent for everybody else too? I'd hate to break my teammates' runs while experimenting.**

Your teammates are safe. In Managed Agents, `model`, `system` and `tools` are set on the agent object, the persisted definition created with `POST /v1/agents`. A session is allowed to override those three, but the override is scoped to that session only.

That makes an override a good fit for your experiment: try a different system prompt, model or tool set in one session, and the change does not carry over to other sessions that reference the same agent. You still need a pre-created agent in order to do this, since the session references one by ID whether or not it overrides anything.